HIPAA status on Claude Platform is recorded as Eligible for the tool that gives Claude the `view`, `str_replace`, `create` and `insert` file commands. The applicable endpoint for that status is the Messages API path `/v1/messages`, used with the `text_editor` tool. In plain terms, HIPAA readiness eligibility extends to the text editor tool.